Taking a zero data retention (ZDR) eligibility mark off an end customer on the Claude API is done with a user profile update, after their requests have stopped going out with ZDR. With the Python SDK, call the beta method, pass the beta yourself, and substitute your own profile ID:

```python
client.beta.user_profiles.update(
    "uprof_...",
    policy_attestations={"efs_edc_20261119": None},
    betas=["platform-efs-attestation-2026-11-05"],
)
```

Python's `None` stands for `null` here, and the beta matches the one sent when the mark was made. Success is visible in the returned profile, whose `policy_attestations` no longer lists `efs_edc_20261119`.